**Why a fork's edits show up in the original session**

Suppose an agent built with the Claude Agent SDK modifies files during an experimental branch of a conversation, and the original session, running in the same directory, then finds those files changed. That is expected behavior. A forked session gets a separate conversation history but no separate copy of the files on disk, so its edits are real for every session in the directory. An app that needs to branch file changes and roll them back should use file checkpointing.